**Q: A coworker mentioned something called Nimble for Claude. What is it, and what would it let Claude do?**

Nimble is a plugin listed in the Claude marketplace, where it is described as a web data toolkit. Once it is installed, Claude can fetch pages, run searches, scrape content and crawl the live web. The listing's own summary names the main actions as search, extract, map and crawl, and adds working with structured data agents, meaning agents that extract data in a structured form. So the plugin covers both finding information online and pulling it out of pages in an organized shape.